The staff-directory sync at a regional library network now runs on a new secret, and its maintainer wants the previous one gone. He has clicked through the Claude Enterprise member list twice without finding anywhere to remove it.

What he is looking for is the list of Admin API keys, and a Claude Enterprise organization has two places to delete an old key:

- In claude.ai, the **Keys** section of the API settings page at https://claude.ai/admin-settings/api-access. In the menus, this page is labeled **API** under **Organization settings**.
- On admin.claude.com, the API keys page at https://admin.claude.com/api-keys.

Either place does the job. He should delete the key only after his integrations have switched to its replacement. He should not skip the step either: a key created in claude.ai does not expire, and its secret keeps working for anyone who has a copy.